**Q: I've always treated interface text as the finishing touch that adds flavor once the visuals are done. Does Anthropic's frontend-design skill see copy that way too?**

It takes a different view. According to the frontend-design skill in the claude-plugins-official repository, "Words appear in a design for one reason: to make it easier to understand and use." The skill classes words as design content and says outright that they are not decoration.

That classification sets the standard for writing them. Claude is told to give copywriting the same intentionality and minimalism that it would give to spacing and color. A label or sentence is therefore chosen as deliberately as a margin or a palette, and its purpose is to help someone understand or use the design.